Drift away from a household's target allocation to alternatives matters in both directions, overweight and underweight. To catch it, alternatives are sized as a percentage of household assets under management and compared with the IPS (investment policy statement) target. A percentage the platform reports is favored over a hand calculation, and the origin of the target is recorded, since it may come from a platform or from the advisor. This check is the alts % vs. target flag in the alts-brief skill of Anthropic's Claude for Financial Advisors plugin.